Fine-tuning is an advanced technique for improving Claude's ability to generate summaries. It consists of training Claude on a custom dataset, one that specifically aligns with your legal summarization needs, so that the model adapts to your use case. The technique is among the strategies to consider in complex scenarios, where you want performance gains beyond what standard prompt engineering techniques provide. At present, fine-tuning is offered only through Amazon Bedrock.